**Q: How do I get `/code-review` in Claude Code to report more findings than it normally does? Is there a flag I pass each time?**

There's a flag, but you don't have to repeat it. Claude Code 2.1.288, released October 2, 2026, added `--max-findings <n>|all` to `/code-review`, to report more or fewer findings than the usual limit. Pass a number or `all`:

```
/code-review --max-findings 5
/code-review --max-findings all
```

Your choice is reused on later reviews, which is easy to forget. After you pass `5` or `all` once, it stays in effect until you reset it with `default`:

```
/code-review --max-findings default
```